# Reviewer's briefing: checking variance commentary before it reaches leadership

Anthropic's finance plugin, in the knowledge-work-plugins repository, contains a variance-analysis skill that states it does not provide financial advice and that qualified financial professionals should review its analyses before reporting. The skill's own standards give such a reviewer a practical list to work from.

**The written explanation.** Confirm that it runs 2-4 sentences and names the actual driver. Each driver should carry a dollar and a percentage impact, the text should give a cause rather than restate the result, and it should say whether the variance is expected to continue and what follow-up or decision is required.

**Phrases to send back.** The skill flags circular lines such as "Revenue was higher than budget due to higher revenue" and vague ones such as "Expenses were elevated this period". It rejects "Timing" when nothing says what came early or late or when it will normalize, and "One-time" when the item goes unexplained. "Various small items" is not acceptable for a material variance, which needs further decomposition. Commentary that covers only the biggest driver and ignores offsetting items also fails.

**The waterfall chart**, which steps from a starting value to an ending value through signed drivers. Look for 5-8 drivers at most, with smaller ones grouped as "Other", ordered from largest positive to largest negative or in logical business sequence. Start plus drivers must equal end. Each bar needs an amount and a short description, visual charts use green for favorable and red for unfavorable, and a "Total Variance" summary bar should be present.

**The bridge reconciliation table.** It lists each driver's amount, share of the variance and cumulative total, and it closes on a total row of 100%. A driver above 100% is not necessarily an error, since offsetting items can produce one.